**Confirming Anthropic's tax registration in Japan**

To confirm Anthropic's registration as a qualified invoice issuing business, a Japanese customer can use the National Tax Agency's "Qualified Invoice Issuer Publication Site." That registration is what lets corporate customers claim input tax credits for Japanese consumption tax (JCT). The value to look for on the site is T7700150134388, which is Anthropic's Qualified Billing Business Registration Number.